The four Key Relationships lists in the Sales/BD template of the S&P Global plugin's tear-sheet skill each have a stated sales purpose. Customers are who the prospect sells to, and they show its go-to-market and any shared target customers. Vendors / Technology covers what the prospect buys, which identifies displacement or integration opportunities. Partners are who it works with, pointing to co-sell angles and mutual connections. Competitors are who it competes against, and they supply positioning context. The template is a briefing document for sales and business development teams preparing for a client meeting.